During a stand-up, a product manager named Diego takes notes in Claude Docs. He wants to drop in a checklist, tag a teammate and add a small celebratory symbol without breaking his typing rhythm to click on pop-up lists.

Three lists in Claude Docs share one set of keys. Typing / opens the insert menu for blocks such as a table, code block, checklist or date. Typing @ opens the mention list for a person, a date, a doc tab or another doc. Typing : opens the emoji list, which inserts an emoji by name.

In all three, Diego keeps typing to filter the choices and moves with the Down arrow and Up arrow. Return (Enter on Windows) or Tab chooses the item he's on, and Escape dismisses the list.